**How to add Claude API access when you already have a Claude Max or Team plan**

This guide is for people whose Claude account is on the Max plan or the Team plan and who want to start using the Claude API. API access comes through a different account, the Claude Console account, so the work is to get into the Claude Console and then connect it to your plan.

1. Confirm which email address your Claude account uses.
2. Sign in to the Claude Console with that same address. Anthropic's Help Center recommends matching the two emails, and one address is permitted to hold both a Claude account and a Console account.
3. Link a Claude Console organization to your Max or Team plan. Both plans include monthly credits for the Claude API, and linking the organization is the step that claims them.

Steps 2 and 3 do separate jobs. Using a matching email follows Anthropic's sign-in advice, while the credit claim is made by linking a Console organization to the plan. If you stop after signing in and never link an organization, you have not yet taken the step that claims the monthly credits.

At the end you hold two accounts under one email address: the Claude account that carries your Max or Team plan, and the Console account through which you reach the Claude API.